**Why an approval policy adds to the bill**

An approval policy for GitHub pull requests can generate charges in two ways. Each classifier run costs tokens, and so does each Code Review the policy requests. A classifier is something a policy rule names, for example `claude/code_review`. These charges belong to Claude Approvals, the public beta Claude Ship agent for Team and Enterprise organizations, and they are paid from usage credits separately from the plan's included usage.